**Q: Scopes to fetch and edit a single Zoom Phone user's profile?**

Both calls use the resource name `user`. The granular OAuth scopes reference in the Zoom plugin, found in Anthropic's `knowledge-work-plugins` repository, lists three scopes for each endpoint: an unsuffixed one, one ending in `:admin`, and one ending in `:master`.

```
# Get a user's profile
phone:read:user
phone:read:user:admin
phone:read:user:master

# Update a user's profile
phone:update:user
phone:update:user:admin
phone:update:user:master
```

Reading the profile falls under the `read` action and changing it under `update`. A user's profile settings are separate endpoints with their own `user_setting` scopes, and listing all phone users is also a separate endpoint, using `phone:read:list_users:admin` or `phone:read:list_users:master`.